**One correct and one incorrect selection per enum variety**

A correct selection and an incorrect selection were each run against every kind of enum schema proposed for elicitation in the Model Context Protocol (MCP). Multiple selection, where a user picks several entries, was tested in untitled and titled forms. Single selection was tested in untitled and titled forms too, and the legacy titled single selection form, which uses `enumNames` for display names, received the same pair of tests. These checks are recorded in the appendix of SEP-1330, created on 2025-08-11.